A university spin-out's counsel is stuck on a sentence in a research agreement that could give improvements to either party, depending on how it is read. He is concerned that an automated review will pick one reading and present it as settled. The ip-clause-review skill, from the ip-legal plugin in Anthropic's anthropics/claude-for-legal repository, sets a decision posture against that. When a clause could be read to allocate IP either way, the skill tells Claude to flag it for attorney review and to surface the factors cutting both ways. Its instruction is explicit: "Never silently decide a subjective allocation question." For his sentence, the memo should thus mark the ambiguity and lay out what favors each reading, leaving the call to him. This matches the plugin's general division of labor, in which it drafts the memo and a lawyer reviews, verifies and decides.